A Claude Enterprise user choosing a model can start from the shape of the task. Well-scoped everyday work, such as drafting text, running an analysis or getting a question answered, calls for a fast model, and Anthropic's suggested guidance points to Claude Sonnet. A difficult problem with many steps, a coding job, an agentic task, or any case where the quality of the result outweighs speed calls for Claude Opus. Admins are encouraged to pass this split along to their users.